**`//`-absolute paths in Claude Code deny rules**

A `//`-absolute path in a Claude Code `Read` deny rule names a location by its absolute path, as in this pattern:

```text
Read(//absolute/path/to/repo/**/vendor/**/*)
```

Use this form in the repository root's `.claude/settings.local.json` if you start sessions from subdirectories. A relative pattern such as `Read(./**/vendor/**/*)` anchors at the session's current working directory, not the repository root, and keeping it in the root file does not change that.